**A short checklist for staying ahead of Claude deprecations**

*Writing our team's ops handbook. What habits does Anthropic itself recommend around model deprecations, and is there anyone to ask when we get stuck?*

Anthropic recommends four practices:

1. Look at the documentation regularly for news about model deprecations.
2. Try your applications on newer models well ahead of your current model's retirement date.
3. Change your code to the recommended replacement model as soon as you can.
4. Reach out to the support team with questions or for help with a migration.

The fourth item answers your second question. The third is worth stressing in the handbook, because a deprecated Claude model, though still functional, is likely to be less reliable than an active one.